**Do IP allowlist updates and the Compliance API toggle need an access token?**

By default, yes. Each one affects how a Claude Console organization is protected or monitored, so the Admin API classes both as *sensitive actions*, the requests that can change access, weaken protections, or move data.

```
POST /v1/organizations/ip_allowlist
POST /v1/organizations/compliance_settings
```

The first request replaces the IP allowlist. The second switches the Compliance API on or off, and both directions count as sensitive. Use an access token with the `org:admin` scope for them; it's short-lived, which limits the damage from a leak. No type of API key can perform these requests unless an admin has made the exception for API keys.